Semgrep, a cybersecurity company that uses Claude in Amazon Bedrock, aims to ensure that AI accelerates software development while security is maintained. Anthropic's case study links this aim to two of the company's efforts. The first is an open-source Model Context Protocol (MCP) tool that lets AI assistants like Claude scan generated code for vulnerabilities before delivery. The second is organizational memory features, in development when the case study was written, that learn from developer comments and decisions. Semgrep intends these to benefit the entire software industry with both speed and safety.